**Where a Workspace's data is stored**

The region that holds a Workspace's stored data is decided when the Workspace is created through the Claude API, and it cannot be changed afterward. Only one region value exists for it, `"us"`, and a request to `POST /v1/organizations/workspaces` that says nothing about storage location receives that same value by default. In both the request and the returned Workspace object, this immutable storage region is the `workspace_geo` field inside `data_residency`, shown here as a fragment:

```json
"data_residency": {
  "workspace_geo": "us"
}
```